A technical writer has a nightly script that drafts changelog entries with Claude Code, using his stored claude.ai login. Nobody watches it run, and he wants advance notice before the login runs out.

Claude Code already gives that notice. A stored claude.ai login ends between an earlier and a later date. Once the later date is under 10 days away, a `claude -p` run with text output prints `Warning: this sign-in` on stderr. His script therefore needs to keep stderr somewhere he will read it, and he can search that log for the phrase.

When the warning shows up, he signs in again in the browser with `/login` or `claude auth login` before the earlier date. To see both dates, he runs `claude auth status --text`, which shows a `Sign-in` line in v2.1.318 or later. The nightly runs themselves don't extend the login.